`openshell logs` shows NVIDIA OpenShell's own record for a sandbox, which does not depend on what the agent says. The OpenShell quickstart for Claude Managed Agents filters it down to policy decisions:

```sh
openshell logs "$sandbox" --source sandbox -n 500 | grep -E 'ALLOWED|DENIED' | grep -v SSH:
```

Each connection and each request gets one `ALLOWED` or `DENIED` line giving the program, the destination and the reason. Two limits apply. Passing `--level warn` hides policy events, so it should be left off, and filesystem denials are not logged.